**A counter that two calls update at once**

Two custom tool calls that increment the same counter may be in progress together in a Claude Managed Agents session created with async tools, so the counter has to be guarded. The overlap follows from how the client is built. It must go on consuming the event stream, because new calls can arrive while the agent keeps working, and a long job inside the read loop would halt that reading. The pattern that results is to run slow tools in the background and protect their shared state.